**Deciding which images deserve strict treatment**

Ask of each image you send to Claude whether you will act on coordinates from it. A screenshot you plan to click on qualifies, because a resize would shift the positions Claude returns relative to your copy. A logo included for reference does not, and shrinking it does no harm. Both may travel in a single Messages request, since a strict setting on one block has no effect on its neighbors. Put `"transformations": {"oversized_image": "error"}` on the screenshot's block and let the logo use `"downsize"`, the default.